Ingrid is writing a dispatcher for a travel agency's automation: it receives blocks that request browser actions and routes each to the right handler. She wants to know what these blocks have in common so that one parser can validate them.

In the Claude platform's beta Messages API, browser tool use blocks such as `BetaBrowserCloseTabToolUseBlock` and `BetaBrowserDoubleClickToolUseBlock` share one layout. The first looks like this:

```
type: "tool_use"
id: string
input: BetaBrowserCloseTabInput
name: "close_tab"
toolset_name: "browser"
caller: optional BetaToolUseCaller
```

The `id` must match the pattern `^[a-zA-Z0-9_-]+$`, which allows letters, digits, underscores and hyphens. The double-click block differs only in `name`, which is `"double_click"`, and in `input`, which is a `BetaBrowserDoubleClickInput`. Ingrid can check `type` and `toolset_name` once, route on `name`, and treat `caller` as a field that may be absent.